# Starting a plugin's server the way the project always has

In Samuel's project, everyone launches the server with `npm run start`, so he used the same command for the local MCP server in his plugin. The developer portal's validation for the Claude plugin directory answered with **MCP server command wasn’t read** and held the plugin for a reviewer.

That hold applies when a local MCP server starts through a shell or through a package-manager script such as `npm run`. The directory expects the server to start by running a file in the plugin with plain arguments:

```bash
node ${CLAUDE_PLUGIN_ROOT}/server.js
```

`${CLAUDE_PLUGIN_ROOT}` is the variable that Claude Code sets to the plugin's installation directory. Samuel finds the file that his npm script was launching, makes sure it is inside the plugin folder, since people who install the plugin get only that folder, and names it directly.